The `xhigh` effort level is supported on Claude 4.7 and later models, which also support `max`. These are the two highest values of the effort parameter, Claude Platform's control over how many tokens a response uses. Outside that group, exactly three models accept `max`: Claude Mythos Preview, Claude Opus 4.6 and Claude Sonnet 4.6. None of those three supports `xhigh`. Claude Opus 4.5 (`claude-opus-4-5-20251101`) supports effort but belongs to neither group.